The LeanData MCP for Claude includes BookIt user management among its admin features. An admin working through Claude can invite reps, change which product access those reps have, and offboard them from every pool. The plugin is listed in the Claude marketplace and connects Claude to LeanData Orchestration and Scheduling.